**When the support-desk example in single-agent-loop-kit calls a subagent like a tool, does the subagent start from a clean slate rather than inheriting the router's conversation?**

Yes. The function `run_subagent_as_tool` in `app/subagents.py` runs the subagent in a fresh context. The subagent receives its own prompt plus a second prompt file, `prompts/subagent_response.md`. Once it answers, the function checks the result against the schema in `app/subagent_response.schema.json`. The function came in with the v1 change of the as-tool run, where it lets the router call the `diagnostics` subagent through the `diagnose_device` tool and get back a structured, checked result.